Integrating generative AI in a scalable, reliable and secure way was the reason Lonely Planet gave in August 2023 for turning to Claude 2 on Amazon Bedrock, a fully managed service offering foundation models via an API. The result, in the company's account, was that customers could more easily access its travel content when and how they want. This explanation, quoted by Anthropic, came from Chris Whyde, Lonely Planet's Senior Vice President of Engineering and Data Science.